Vambe's engineering team spent less time debugging after adopting Claude: the share of its workload dropped from 40% to 10%, according to the Claude Platform case study on the Chilean startup. That change freed 120 hours per month for feature development. Customer onboarding also got shorter, going from seven days to three days.